Millions of app-store reviews need theme labels, and an analytics developer has no deadline pressure. The open question is which Claude model fits the budget.

The Batch API handles such volumes asynchronously at 50 percent off. Prices per million tokens include:

| Model | Input | Output |
| --- | --- | --- |
| Claude Fable 5.2, Mythos 5.2 | $4 | $20 |
| Claude Fable 5.1, Fable 5, Mythos 5.1, Mythos 5 | $5 | $25 |
| Claude Opus 5.6, 5.5 | $2 | $10 |
| Claude Opus 5, 4.8, 4.7, 4.6, 4.5 | $2.50 | $12.50 |
| Claude Sonnet 5.6, 5.5, 5 | $1 | $5 |
| Claude Sonnet 4.6 | $1.50 | $7.50 |
| Claude Haiku 4.5 | $0.50 | $2.50 |

For 50 million input and 5 million output tokens, Claude Sonnet 5.6 costs $75 and Claude Haiku 4.5 costs $37.50. The Mythos models have limited availability.